The AI / Machine Learning list in `sector-seeds.md`, the sector seed reference of the S&P Global funding-digest skill, sits under Technology / Software. Its seeds, the companies used to start a search when a user names only the sector, are OpenAI, Anthropic, Databricks, Scale AI, Cohere, Hugging Face, Mistral AI, xAI, Perplexity AI, Runway ML, Together AI, Character.ai, Groq, Stability AI, Aleph Alpha and Magic AI.